**Server Cards and `server.json`: compatible field names**

MCP Server Cards and the MCP Registry's `server.json` serve different consumers but overlap in some concepts, among them identity, documentation and remote endpoints. SEP-2127, the Final Model Context Protocol (MCP) proposal created 2026-01-21 that charters the Server Card extension, has the two formats use compatible metadata and field names in those areas where practical. A Server Card is a static document describing a remote MCP server, while `server.json` describes Registry entries. Matching names cut down on needless translation, and each owner remains free to evolve its own schema.